The post-February 2026 bot join flow for external meetings, as given in the partner-built Zoom plugin's bot-authentication reference, has four steps. A Meeting SDK bot generates the JWT signature, gets an OBF (On-Behalf-Of) token for the meeting number, waits with retry logic for the authorizing user to join, and calls `ZoomMtg.join` with `obfToken`:

```javascript
const signature = await generateSignature(sdkKey, sdkSecret, meetingNumber, 0);

const obfToken = await getOBFToken(accessToken, meetingNumber);

// ... implement retry logic ...

await ZoomMtg.join({
  signature: signature,
  sdkKey: sdkKey,
  meetingNumber: meetingNumber,
  passWord: password,
  userName: "Meeting Bot",
  obfToken: obfToken,  // For external meetings
});
```